**Migration note: adding async tools to a Python agent that already uses message threads**

An existing loop on `claude-opus-5-6` uses message threads, the Messages API beta that keeps a conversation on the server between requests. The team now wants async tools, whose results can arrive on a later request (late results). Four things need attention.

**1. Measure call durations.** Threads expire 5 minutes after their last request. If most late results would arrive after expiry, each would draw a 404 `thread_not_found` and force a replay of the full conversation. In that case, drop the `thread` field for these conversations.

**2. Put the wait tool in the create call.** The wait tool is part of async tools, and continue requests can't send `tools`, so the create request is the place to declare it:

```python
reply = client.beta.messages.create(
    model="claude-opus-5-6", max_tokens=16000,
    system=SYSTEM,
    tools=tools,  # your tool definitions, with the wait tool among them
    messages=history + new_messages,
    thread={"type": "create"},
    betas=["message-threads-2026-08-12"],
)
```

**3. Keep messages until a helper call succeeds.** For services on the SDK's thread helper, replays resend running results (for calls still in progress) and late results as they were sent. When a helper call fails before any response starts, API errors included, the helper drops that call's messages. Hold them in your code and resend them.

**4. Check for `compact_20260112`.** This edit compacts at a token threshold, and a thread may send it in one form only, described in the Claude Platform guide "Compaction at a token threshold". With async tools, a call can still be running when a `compaction` block arrives, and the conversation must then leave its thread, so the loop needs a path that sends requests without `thread`.